The 3P updates guide in Anthropic's internal-comms skill (anthropics/skills) limits each section of a 3P update, namely Progress, Plans and Problems, to no more than 1–3 sentences that are clear and to the point. It asks that the content be data-driven and generally include metrics where possible. For tone, the guide calls for writing that is very matter-of-fact and "not super prose-heavy."